**Why does creating a Claude Managed Agents agent give me back a `model` object with more in it than I sent? I only supplied the ID.**

The create and update responses fill in any `model` fields you omitted with their default values. Sending this:

```json
{"id": "claude-opus-5-6"}
```

can therefore return a fuller object, with `effort` shown in object form such as `{"type": "high"}`.

Updates have a wrinkle. When you supply a `model` object whose `id` is unchanged and omit `effort`, the stored level stays as it was; change the `id` and an omitted `effort` resets to the new model's default. The other `model` fields are replaced along with the object, so leaving out `inference_geo` clears the agent's geography pin.